**Q: I figured I could put a `{{key}}` placeholder in `bootstrap_url` so each user hits their own path. That works in the Claude Office add-in, doesn't it?**

It doesn't. The Claude Office add-in expands `{{key}}` templates in one place only: the `url` and `headers` values of an `mcp_servers` entry. Every other value is used exactly as written, and that includes `bootstrap_url`, the address of the endpoint that returns per-user config. A `{{...}}` placed there stays literal in the URL the add-in requests.

The claude-for-msft-365-install bootstrap guide says to tell users apart by the Entra token that your endpoint validates, not by a templated URL.